**A spend limit increase request shows `approved`, but none of our admins clicked approve. Is that a bug?**

No. In the Claude Enterprise Admin API (public beta, for Enterprise plans with usage credits enabled), `approved` means the request was resolved with approval, and that happens in three ways:

1. An admin approves it explicitly, which writes a per-user spend limit at the amount the admin supplies.
2. Some other admin action makes usage credits available to the member, such as raising a seat-tier limit or enabling usage credit billing for the organization.
3. Anthropic support raises a limit on your organization's behalf.

If nobody approved the request directly, one of the last two routes applied. In all three cases the request's `spend_summary` field becomes `null`.